The maker of an office chat bot wants to demo a single instruction that ends with a working program: install a library, write a script that fetches a joke, and run it. He assumes he must split this into three prompts and carry the file between them himself.

The Claude API's bash tool (`bash_20250124`) lets Claude chain commands across tool calls, and the application runs each one in the same persistent shell session. Claude's calls can go like this:

1. `{"command": "pip install requests"}` installs the package.
2. A command that opens with `cat > fetch_joke.py << 'EOF'` writes the script through a heredoc, meaning text supplied inline up to a closing `EOF` line.
3. `{"command": "python fetch_joke.py"}` runs it.

Step 3 finds `fetch_joke.py` because the session maintains state between commands, so a file created in one step is available in the next.